# Questions and Answers: Claude for Financial Services

**What is Claude for Financial Services?**
It is an offering that extends what Claude can do for finance work. Claude can already connect to financial data tools, and Claude for Financial Services adds expanded services beyond that ability.

**What comes with it?**
Three things are included: connections to financial data, specialized Skills, and expert implementation support.

**What are the Skills for?**
They are built for institutional-grade analysis and frameworks. Valuation is one example of an area that they cover, and financial analysis is another.

**Our analysts have never used Claude. Is there help with getting started?**
Yes. Expert implementation support is part of Claude for Financial Services. It consists of onboarding tailored to the customer, training, and best practices.

**Is it only a set of data connections?**
No. Financial data connections are one part of the offering, and the Skills and implementation support come in addition to them.

**What does the basic modeling workflow in Claude look like?**
A user links Claude to data platforms through connectors, which are integrations that give Claude access to providers such as S&P Global and Daloopa. The user then points Claude to the deal under evaluation and describes its terms. The output is a set of working spreadsheets for financial analyses, such as an Excel model with base, upside, and downside scenarios, a sensitivity analysis, and a table of comparable companies.